**Is batching Claude Opus 4.7 requests purely a cost thing?**

Cost is one of two benefits. On the Message Batches API, Claude Opus 4.7 gets a 50% discount on both input and output tokens. Applied to the base price of $5 / $25 per million input / output tokens, that works out to $2.50 / $12.50.

The other benefit is longer output. A synchronous Messages API request to Claude Opus 4.7 stops at 128K output tokens, whereas a batch request can go up to 300K. That higher limit is a beta feature, and it requires this beta header:

```
output-300k-2026-03-24
```

Batching alone gives you the discount. The 300K max output needs both the Message Batches API and the header.